Getting rid of a single design or deck that is no longer needed starts in the sidebar of Claude Desktop for Claude for Government. The user clicks **Artifacts** there and opens the menu on the item to remove. The option to choose in that menu is **Delete**, followed by a confirmation. These steps apply to items created with the Design and Slides beta, which administrators enable for version 6.6395.0 and newer.